A developer at a property management firm is wiring a Zoom integration and wants to know which permission each API call needs. She also wants to know where the list she is reading came from, so she can compare it with Zoom's own documentation.

The Zoom plugin for Claude, in the anthropics/knowledge-work-plugins repository, carries a granular OAuth scopes reference at `partner-built/zoom-plugin/skills/oauth/references/granular-scopes.md`. It is a set of tables with two columns, "API Endpoint" and "Granular Scopes", so each Zoom endpoint sits beside the scope strings listed for it. One row pairs "Create a monitoring group" with `phone:write:monitoring_group:admin`.

The file names its origin at the top: Zoom's page at developers.zoom.us/docs/integrations/oauth-scopes-granular/. She can look up an endpoint in the plugin's tables and then check the same mapping on that Zoom page.